A list command in the Anthropic CLI (`ant`) may return far more rows than the number the developer passed. The usual cause is that the number went to `--limit`, which only sizes each server page while automatic pagination continues through the rest. To stop after a fixed total of results, whatever the page size, pass that total as `--max-items N`.